Every failed job in a ski resort's snow-report compiler was logged as just "error", because the Python handler read only the top-level type of the outcome. The jobs are workflow runs in Claude Managed Agents (beta), agent-written programs that run many agents, and each ends with a `workflow_run.status_ended` event holding a `result`.

For a failure, the detail sits one level down, in an `error` object: `{"type": "error", "error": {"type": "timeout_error", "message": "..."}}`. The `message` is safe to log. With the event parsed as a dictionary:

```python
result = event["result"]
if result["type"] == "error":
    log(result["error"]["type"], result["error"]["message"])
elif result["type"] in ("completed", "stopped"):
    log(result["type"])
else:
    log("ended some other way")
```

Unknown values need a path too. An `error.type` the handler doesn't recognize is still an error, and an unrecognized `result.type` means the run ended some other way.